**Q: I manage several teams using Claude Code, and I can't tell who's spending what or put a ceiling on it. Some requests go to Anthropic and some to a cloud provider. Can one tool cover all this?**

An LLM gateway can. It's a service your organization runs between Claude Code and the provider. For visibility, a gateway attributes usage by developer or team regardless of which provider serves the request, so mixed upstreams don't prevent attribution. For spending, it enforces budgets and rate limits in one place. It can also log every model request for compliance.

These capabilities apply with Anthropic's API or a cloud provider as the upstream. Give each developer an individual gateway credential so that usage is attributed to that person.